**`anthropic-version` and `anthropic-workspace-id` on Download Eligibility List**

`anthropic-version` and `anthropic-workspace-id` are optional string headers accepted by the Claude API's Download Eligibility List endpoint, which returns the file of one eligibility list version. They sit alongside `anthropic-beta`, which must contain `platform-efs-attestation-2026-11-05` because the endpoint is in beta. An example value for the version header is `anthropic-version: 2026-10-21`. Calling the endpoint requires being a platform that Anthropic has approved for this.